To find out which matter is currently active in Anthropic's corporate-legal plugin from claude-for-legal, there is only one place to look, since no separate state file exists. The practice-level CLAUDE.md has an `Active matter:` line beneath its `## Matter workspaces` heading, and the `matter-workspace` skill relies on that line alone. Running `switch` changes it to point at another matter, while running `none` gives it this value:

```
none — practice-level context only
```